Lot descriptions for one seller keep getting refused at an online auction house that uses Claude Platform on AWS. The developer checks the seller's record, sees nothing flagged, and is about to rule out any limit from Anthropic.

That conclusion isn't supported on this platform. The record is a user profile, and its enforcement fields, `enforcement_status` and `enforcement_actions`, describe actions: restrictions or bans that Anthropic has opened. On Claude Platform on AWS these fields can't be relied on to report actions. A user profile there may show an open action, or it may show `unrestricted` with an empty `enforcement_actions` while an action is open.

The clean-looking record therefore leaves the cause undecided. When asking Anthropic about a refused request, the developer includes the request ID and the seller's `uprof_` user profile ID.